A release manager at a game studio has been asked to pull down a copy of an earlier edition of something his team published to Claude Platform, so he can compare it with the current one on his laptop. The item is a skill, and in the Claude API beta a skill can have several versions.

He first lists them, then downloads the one he wants:

```
GET /v1/skills/{skill_id}/versions
GET /v1/skills/{skill_id}/versions/{version}/content
```

The second request, Download Skill Version Content, returns that version's content as a zip archive, so he unpacks it before comparing.

The remaining version endpoints use the same paths. POST on `/v1/skills/{skill_id}/versions` creates a new skill version. On `/v1/skills/{skill_id}/versions/{version}`, GET reads one version and DELETE removes it. Only the path ending in `/content` delivers the zip archive.